After a two-star review of a kitchen job, a cabinetmaker writes four paragraphs in reply. Every sentence is accurate and polite, and he wonders whether to post it as it stands.

The review-reputation skill in Anthropic's Small Business plugin would keep the reply much shorter. Its response-patterns reference sets the limit for review responses at under 60 words. The reason it gives is that "A long reply reads as arguing, whatever it says." Courteous wording does not solve the problem, because the length itself creates the impression.

The skill's own example of a good reply to a negative review fits easily inside the limit:

> Nine days for a blower motor is too long, and you shouldn't have had to chase us for updates. We've changed how we order parts so this doesn't repeat. Call me directly at 555-0142 and I'll make the wait right. — Ray